Players stuck in an escape room press a button for a hint, and the venue's TypeScript server should have Claude phrase it. The developer wants AWS permissions and AWS billing, and needs to know which npm package to add.

For Claude Platform on AWS, which Anthropic operates through AWS infrastructure, the package is `@anthropic-ai/aws-sdk`:

```bash
npm install @anthropic-ai/aws-sdk
```

Its default import is the client class, spelled `AnthropicAws` in TypeScript, while Python spells its class `AnthropicAWS`.

```typescript
import AnthropicAws from "@anthropic-ai/aws-sdk";

const client = new AnthropicAws();
await client.messages.create({
  model: "claude-opus-5-6",
  max_tokens: 1024,
  messages: [{ role: "user", content: "Hint at the clock puzzle without solving it." }],
});
```

With an empty constructor, the environment must supply `AWS_REGION` and `ANTHROPIC_AWS_WORKSPACE_ID`, since neither has a default. After construction the client is used like the first-party one, with bare model IDs.